# Worked Example: One Chat Engagement on Android

Suppose a developer is adding a Zoom Contact Center chat channel to an Android app. This walkthrough follows the Android SDK lifecycle guide included in the Zoom plugin, a partner-built Claude plugin in Anthropic's knowledge-work-plugins GitHub repository.

**When the app starts.** The developer puts SDK initialization in `Application.onCreate`, where it happens once. The developer also chooses to set the context user name. That step is optional, and it belongs before the channel is launched.

**Preparing the chat channel.** Four actions follow in sequence:

1. The service is retrieved from `ZoomCCInterface`.
2. A `ZoomCCItem`, the object used to initialize the service, is built.
3. The item goes to the service through `service.init(item)`.
4. At least one listener is added.

**Opening the chat.** Chat is launched with two calls in this order, and a ZVA channel would use the same pair:

```
login()
fetchUI()
```

**Finishing.** The guide gives three separate cleanup actions, each tied to its own situation. When the engagement needs to end, the developer uses `endChat`; the guide lists `endVideo` beside it. When the app needs callbacks to stop, it calls `logoff()`. In teardown paths, for which the guide names `onDestroy`, the service is released:

```
releaseZoomCCService(key)
```

Ending the engagement and logging off are conditional on need, while the release call is assigned to teardown code.